**Writing this in Go. For a recurring Claude agent, which pieces are mandatory and which are extras? I'd like to attach a repo too.**

Creating a scheduled deployment (beta, Claude Managed Agents) takes the session configuration needed for execution plus a `schedule`, which is spelled `Schedule` in Go and C#.

Agent configuration and environment configuration are required, along with at least one initial event that starts each session's work. Files, GitHub, memory stores, and vaults are optional.

Your repo adds a condition: `github_repository` resources require a cloud environment, and so do `file` resources. Point the deployment at a cloud environment if you plan to attach either one.